Halfway through a tutorial notebook, a contract data engineer at a law firm sees a call fail because his account is not allowed to make it. He is running the knowledge-wiki quickstart from the anthropics/claude-quickstarts repository, which depends on Claude Managed Agents (beta). The quickstart's setup file, `skill.md`, names two calls where a permission error can appear: `client.beta.memory_stores.create` and `client.beta.agents.create`. It says Managed Agents is enabled by default for API organizations and that the SDK sends the beta headers itself, so the advice points to the organization's settings. He should ask the organization's admin two questions: whether Managed Agents was turned off, and whether the key he is using was restricted.